**The `server-side-fallback-2026-07-01` beta**

`server-side-fallback-2026-07-01` is the beta identifier for server-side fallback, the Claude Messages API feature that retries a refused request on another model. It has to accompany every request that uses the feature. With the Python SDK, pass it in the `betas` list of `client.beta.messages.create`:

```python
client = anthropic.Anthropic()

response = client.beta.messages.create(
    model="claude-opus-5-6",
    max_tokens=1024,
    fallbacks="default",
    messages=[{"role": "user", "content": "How do I prevent buffer overflows in C?"}],
    betas=["server-side-fallback-2026-07-01"],
)
```